**Being able to justify an effort level in Claude Code**

When a teammate or an admin asks why a task runs at a particular Claude Code effort level, the answer comes from having watched results at neighboring levels. Jumping straight to low or max skips that evidence. Each model's default is tuned to where most tasks finish without overspending, which makes it the starting point. From there you look at the returned work, shift a single level up or down, and rerun. This default, observe and adjust loop is the recommended habit for managing effort.